Setting plugin access for a single group in a Claude Enterprise organization starts with finding that group's identifier. The group endpoints of User management provide it. The value, an `rbac_group_` ID, is what the Plugins API's installation settings use for groups when they define who can use an organization-owned plugin.